Suppose a GitHub push should start a Claude Managed Agents session. The handler that receives GitHub's request and calls `sessions.create()` is regular code in your own application, and Anthropic defines no wire format for that inbound request. The reverse case, in which Anthropic tells your server about the state of a session or vault, is the one that Managed Agents webhooks cover.